# Runbook note: linking an AWS account that sends user profile IDs to Amazon Bedrock

User profiles identify a platform's end customers to Anthropic. An AWS account that sends their IDs with Claude requests on Amazon Bedrock has to be linked to the organization that creates the profiles. This note assigns the work.

**Checks before anyone starts**

- A link can't be removed by the platform itself, and making one can cut off access that Anthropic previously granted the account, such as a data retention exemption. An account with access of its own goes to the Anthropic account team for advice first.
- Where the goal includes zero data retention (ZDR) or Enterprise Frontier Safeguards for this AWS account, the portal procedure below is the wrong starting point. Begin the link from AWS, with directions from the account team.

**Initiator: an admin or owner of the profile-creating organization**

This person starts the link from **Linked accounts** in the Verification Portal, at `portal.anthropic.com`. For an organization on Claude Platform on AWS, the way in is the Claude Console: sign in from AWS holding the **Admin** role, then use **Open Verification Portal** on the Grants or Programs page.

**IAM manager: someone able to manage IAM in the AWS account**

This person follows the instructions the portal gives.

**Initiator again**

The same person who opened the link comes back to finish verification. If asked what the account is used for, they choose **Customer use** for an account serving end customers. Revising that choice afterward might mean contacting Anthropic support.

**Done when** the portal displays the account as **Linked**.